Someone who wants to go from a chat request to a finished website, and purchase a domain in that same conversation, can use a plugin from the Claude marketplace. Its listing describes the process as asking for the desired site and its functionality, then receiving a "complete, business-ready site generated for you in minutes." That claim comes from the listing of the Wix plugin, titled "Wix: AI website builder & custom domains".